The Vanta plugin for Claude is used, after installation, by asking questions in plain language. Its marketplace listing offers four example prompts: "What's my SOC 2 completion status?", "Show all my most important failing tests", "Draft a PR to fix my infrastructure misconfigurations within this repo", and "Summarize our gaps ahead of the audit". In the third prompt, PR means pull request.